Seat assignment in Claude for Government can happen in two ways. An organization's owner can assign a seat manually, and seats can also be assigned automatically. The seat matters because its tier determines how much Claude usage a person gets and which Claude models they may use. A user who has no seat should ask their organization's owner for one.